Marcus, a computer science student, types `/` in Claude Code and clicks an entry in the list that pops up. The command's name lands in the input box and then nothing happens. He recalls an earlier version in which a click set the command off at once, and he wonders whether something is broken.

The behavior is intended. Claude Code 2.1.162 (June 3, 2026) changed the slash-command autocomplete menu, which is the list of commands suggested while typing one. Since that release, clicking a command fills it into the prompt instead of running it immediately. Pressing Enter runs it.

For Marcus the sequence has two steps: click the command to place it in the prompt, then press Enter. A stray click in the menu leaves text in the prompt and runs nothing.